**We moved offices and our tax info changed. If I fix our details now, last month's Claude API invoice will update too, right? Or Anthropic can correct it?**

Neither will happen. The name, address, and tax information on a Claude API invoice come from your billing details as they stood when the invoice was issued, and issued invoices can't be modified or corrected. Last month's invoice keeps the old address and tax information. What you can do is update your details in Console Settings > Billing, and the changes will appear on future invoices. Since each invoice captures the details in place at issue time, make the update before your next one is issued.